**Q: I used `@claude review always` on a pull request and now I've had enough reviews. How do I turn it off without setting off yet another one?**

Use this command on the pull request:

```
@claude review stop
```

It ends the `@claude review always` subscription on that pull request, and it does so without starting a new review. Two other spellings are accepted for the same command, `@claude review off` and `@claude review pause`, so pick whichever you remember. Don't read too much into the word "pause": it is listed as an alternative to `stop`, which ends the subscription. The Claude Code 2.1.307 release (October 21, 2026) added this command to Code Review.